A name used by the Zoom Video SDK or its API in one version may differ in another. For that reason, a team shipping a React Native integration should compare the names in its code with the current documentation, either the official docs or the `raw-docs` folders, before it releases. This caution comes from the Video SDK React Native 5-Minute Preflight Runbook, the pre-debugging checklist in the partner-built Zoom plugin for Claude in the anthropics/knowledge-work-plugins repository.